The gotchas file of the canva-creator skill, in Anthropic's Small Business plugin, lists auto-selecting a brand template as a failure mode for Canva Pro and Teams users. It states that these users have no brand-template API access. If Claude guesses a template by its name and generates with the wrong one, the owner receives designs in the wrong colors and fonts and has to redo the work manually in Canva. The file's bad example has Claude announcing `Found template "Square Post - Blue". Using this for all feed posts.` and then producing 8 designs in blue for a brand that is green.